**Autocomplete and validation for Claude Desktop bootstrap templates**

Claude Desktop expects exact managed-configuration key names from a bootstrap server, the endpoint that returns each user's settings, so checking a response template while writing it is useful. Both autocomplete and validation come from referencing the bootstrap schema inside the template. A JSON template does this with a `"$schema"` entry. A YAML template uses the `yaml-language-server` comment, with the schema's location in place of the placeholder:

```yaml
# yaml-language-server: $schema=BOOTSTRAP_SCHEMA_URL
inferenceProvider: gateway
```